The registration function takes one object, but the engineer behind a camping-gear packing-list generator has two in hand: one for the trace identifier header and one for the extra metadata header that should accompany each Claude request.

These objects are OpenTelemetry propagators, components that write tracing information into outgoing headers. The Anthropic TypeScript SDK uses the globally registered propagator to send `traceparent` and `baggage`. To register both W3C propagators, bundle them in a `CompositePropagator` and hand that single object to `propagation.setGlobalPropagator`:

```typescript
propagation.setGlobalPropagator(
  new CompositePropagator({
    propagators: [new W3CTraceContextPropagator(), new W3CBaggagePropagator()],
  }),
);
```

`CompositePropagator`, `W3CTraceContextPropagator` and `W3CBaggagePropagator` all come from `@opentelemetry/core`, while `propagation` is imported from `@opentelemetry/api`. The step is needed because `TracerProvider` from `@opentelemetry/sdk-trace` registers no propagator by itself.